**So I set `create_before_destroy` on my Anthropic service account, thinking that was the careful option, and now forcing a replacement fails when it creates the new one. What's going on?**

The two accounts are colliding on their name. In a forced replacement of an `anthropic_service_account` that has `create_before_destroy`, Terraform creates the new account first and archives the old one afterward. At creation time the old account is still unarchived, and two service accounts that aren't archived can't have the same name, so the create fails.

With the Anthropic Terraform provider, the fix is to set a different `name` for the new account in the same apply that replaces the old one. This resource type also has `deletion_protection`, on by default, so turn that off beforehand.